An auction house uploads lot photos once and refers to them by file ID when asking Claude to locate hallmarks. With five photos in a request, a too-large rejection arrives that gives no hint which photo caused it.

The photos are marked `"transformations": {"oversized_image": "error"}`, which makes the Claude Messages API reject rather than resize, and how an image is supplied changes the reporting. Images given by URL or file ID are checked once their bytes have been fetched, and the error message lacks the leading position. Only embedded base64 images are named by position, with a prefix such as `messages.0.content.0`.

Advance testing differs too. Claude's Token counting endpoint can pre-check a marked embedded image, but it rejects URL and file ID images instead of fetching them, so those are checked only at Messages time. Embedding the photos as base64 gives the auction house both the position and the pre-check.